Automation, partnership, and accountability are three lines of inquiry for an educator examining AI's effect on a subject. The educator asks which work in the field becomes automated, where humans and AI working together contribute the most value, and how students can be readied to manage AI systems and stay accountable for them once they enter their careers. Claude Academy frames these as the three key questions of its lesson "AI's impact and your discipline", in the course on teaching AI Fluency.